# Review: a draft staff notice about BAA coverage in Claude Enterprise

An administrator whose organization accepted Anthropic's Business Associate Agreement (BAA) after December 2, 2025 drafted five statements for staff. Each needs correction.

**"The BAA also protects our second Claude organization."**
It covers only the single organization that accepted it.

**"Anything from Anthropic that you can open is covered."**
Access is not coverage. The BAA excludes features such as Claude Console and Cowork in the cloud, along with features currently in beta such as Claude in Office, Claude Design, Claude Slides and Claude Docs.

**"Projects are covered."**
Add the qualifier "in chat". Projects in chat are Eligible Services, the BAA's term for covered features, under versions accepted after December 2, 2025. Projects in other products are not covered, even if accessible in the organization.

**"Artifacts are covered wherever you make or publish them."**
Only artifacts in chat qualify, under the same date condition. Published artifact pages fall outside the BAA, as do artifacts in Cowork (local mode) or Claude Code (local mode), the sessions that run on a member's own computer. Being able to reach them changes nothing.

**"Connectors, Ask Your Org and Claude in Chrome are fine because they work."**
MCPs / Connectors, Enterprise Search ("Ask Your Org") and Claude in Chrome are available to use, but sending data to third parties through them isn't covered. The notice should say that administrators who enable them are responsible for ensuring the workforce uses them in compliance with applicable legal obligations. It could add that Claude in Chrome starts off in organizations that have enabled HIPAA, and that an Owner turns it on in Organization settings > Claude in Chrome.